**Q: I always thought the Claude Agent SDK ignores settings on disk unless you opt in. So leaving `setting_sources` out keeps my Python agent isolated, right?**

That is wrong for claude-agent-sdk 0.2 and later. Since version 0.2, leaving `setting_sources` unset in `ClaudeAgentOptions` loads every settings source, including your personal `~/.claude` settings, just like interactive Claude Code. The option controls which filesystem settings load, such as slash commands, CLAUDE.md, subagents and hooks.

To run in isolation, pass an empty list:

```python
from claude_agent_sdk import ClaudeAgentOptions

options = ClaudeAgentOptions(
    model="claude-opus-5-5",
    setting_sources=[],
)
```

If you want the project's configuration without your personal settings, pass `setting_sources=["project"]`, which loads only the project's `.claude/` directory.